**Q: I'm drafting our incident runbook for Claude credentials. For an exposed Console Admin API key, is "delete the key" a sufficient step?**

Deleting it isn't sufficient if **Allow API keys to perform sensitive actions** was on while the key was exposed. That Claude Console setting lets API keys send sensitive Admin API requests, including invitations. Someone who found the key could have used it to invite themselves as an admin, and deleting the key wouldn't remove them from the organization.

Have the runbook check your members and their roles after the deletion, and remove anyone who doesn't belong. Add a step to look at the setting on the Security page (https://platform.claude.com/settings/security) and turn it off if nothing needs it. With the setting off, which is the default, no API key can perform sensitive actions.